`ant profile get` inspects a profile in the `ant` CLI for Claude Platform, and the `--profile` flag tells it which named profile to look at. Profiles are how the CLI stores sign-ins, each with its own organization and workspace. This command inspects the profile called `other-ws`:

```bash
ant profile get --profile other-ws
```

The value after `--profile` is the profile's name, such as the one given at `ant auth login --profile other-ws`.